**Q: My MCP SEP opened as PR #1850 and `check:seps` is failing. The file still starts with `0000`. Do I wait for someone to assign a number, then force-push?**

You already have the number. A Model Context Protocol (MCP) Specification Enhancement Proposal (SEP) takes its pull request number, so yours is SEP-1850. Rename the file to `seps/1850-<slug>.md`, update the header, and run this command, without which the `check:seps` CI job fails:

```
npm run generate:seps
```

Retitle the pull request `sep(SEP-1850): <description>`. A follow-up commit is enough, with no amend or force-push. Any later pull request about this SEP keeps `SEP-1850` as its scope and links to the SEP in its description.